Your application gets to approve or refuse certain custom tool calls in Claude Managed Agents (beta), and it has to give that answer before executing anything. If it refuses, the tool never runs. The answer travels in a `user.tool_confirmation` event, as in this Python denial with an explanation:

```python
client.beta.sessions.events.send(
    "sesn_011CZkZAtmR3yMPDzynEDxu7",
    events=[
        {
            "type": "user.tool_confirmation",
            "tool_use_id": "sevt_011CZkZcNqT9bT4Xuw6Zr3Mo",
            "result": "deny",
            "deny_message": "Do not create issues in the production project. Use the staging project.",
        },
    ],
)
```

Only an approved call is then executed. The calls that need this treatment are those whose `evaluated_permission` is `ask`.